Ingrid administers her company's Claude accounts. She has one report of users pulled from Anthropic's admin APIs and another of Claude Code usage from her monitoring backend, and she has been matching rows between them by hand.

Claude Code's OpenTelemetry export offers a key that lines the two up. When a user is authenticated, metrics and events include two account identifiers. `user.account_id` is the account ID in the tagged format that matches Anthropic admin APIs, such as `user_01BWBeN28...`. `user.account_uuid` is the account UUID.

Ingrid should join her reports on `user.account_id`, since that format matches the admin API side. A single variable, `OTEL_METRICS_INCLUDE_ACCOUNT_UUID`, controls both attributes despite naming only the UUID. It defaults to true, so both identifiers arrive without extra configuration as long as the user is authenticated.